**Keeping secrets out of the Claude apps gateway's configuration file**

Values like `client_secret`, `jwt_secret` and `postgres_url` don't belong in `gateway.yaml` as literal text. The Claude apps gateway can instead fetch each one when it boots, from either an environment variable or a file. An environment variable is referenced as `${VAR}`, and a file as `${file:/path}`. For example, a database password stored in a file is supplied like this:

```yaml
store:
  password: ${file:/run/secrets/db-password}
```